**What the Manual mode review does with a flagged command**

The Manual mode review is a check of Claude's shell commands that a **Manual** mode session in Claude Desktop's Claude tab requests from the Claude API. It applies in Claude Desktop 19.28495.1 or later when the Claude API is the inference provider. If the review flags a command, that command doesn't run. The app shows no approval request for it, either to the user or to anyone else.